**Same user action, two results in the project list**

Two Claude Enterprise users each delete a project. The first project belonged to the new projects experience (`is_coordinated` is `true`), so the Claude Compliance API no longer returns it or its files, and the remote sessions it held are deleted along with it. The second was a classic project that bundled chats (`is_coordinated` is `false`), so it continues to appear in listings. What marks that surviving entry as user-deleted is a populated `deleted_at`.